A C# file that streams a Claude API response, collects events with `MessageContentAggregator` and reads the final `Message` begins with three imports. They precede code that uses types such as `MessageCreateParams`, `UserMessageParam` and `RawMessageStreamEvent`. The directives are `using Anthropic;`, `using Anthropic.Helpers;` and `using Anthropic.Models.Messages;`.

```csharp
using Anthropic;
using Anthropic.Helpers;
using Anthropic.Models.Messages;

var aggregator = new MessageContentAggregator();
await foreach (RawMessageStreamEvent e in client.Messages.CreateStreaming(parameters).CollectAsync(aggregator))
{
    // handle e
}
Message message = aggregator.Message();
```